Free, evidence-based, easy-to-use information and advice is produced in Australia for general and diverse audiences by the government's independent online safety regulator. The same body provides training and education meant to empower individuals and communities. Claude users reading about Anthropic's compliance with the Digital Industry Standard (DIS Standard) will see both functions credited to the eSafety Commissioner.